**Retired keys and buckets on a disabled control**

Keys and buckets that a region has retired can appear even when the encryption key or storage control for Claude on Google Cloud's Agent Platform is off (`"type": "disabled"`). Retired keys sit in `retired_keys` under `cmek`, each with `expires_at`, `external_key_id` and `region`. Retired buckets sit in `retired_buckets` under `storage`, each with `bucket_name`, `expires_at`, `project_number` and `region`. Alongside those two controls, the object holds `project_number`, `updated_at` and a `type` of `"google_managed_project_data_controls"`. It is the 200 response of the Claude API's beta Get Google-Managed Project Data Controls endpoint.